Suppose a user talked to Claude in the browser side panel, yet the conversation is absent from an export of `claude_in_chrome` local sessions. It may have run as a cloud Cowork session or as a chat in the unified Claude experience. The Compliance API returns the former from the remote session endpoints under `product_surface` `cowork_remote` and the latter from the chat endpoints, with nothing marking their origin. Covering Claude in Chrome fully in a Claude Enterprise organization means retrieving local sessions, every `cowork_remote` session and every chat.